To get a privileged investigation memo for a particular matter from the Employment Counsel plugin in Anthropic's claude-for-legal repository, a user supplies the matter's name after a slash command. Updating calls for the same input, because an existing memo is updated when one is there. The command that handles both cases is the investigation-memo skill:

```
/employment-legal:investigation-memo [matter name]
```